`computer_toolset_20260801` is a toolset version of Claude's computer use tool on the Claude Platform. Setting it up involves configs, member tools and batch actions. A fourth element appears on the output side: results carry a `toolset_name`. A developer integrating this version of computer use with the Claude API therefore works with four concepts: configs, member tools, batch actions and `toolset_name`.